On the help desk, Nora has a ticket from a developer who cannot see the company's private repositories in Claude. Her usual advice is to unlink and link again, and the developer has now disconnected and reconnected GitHub in Claude settings twice with no change. The company's GitHub organization requires single sign-on (SSO).

Reconnecting won't fix this problem in Claude's GitHub integration, because a fresh connection doesn't automatically authorize organizations that require SSO. The developer must still authorize the Claude app for that organization. Nora should send them to github.com/settings/applications, where they open the Claude entry and click "Grant" next to the organization under Organization access. If the button reads "Request", the developer lacks permission, and a GitHub organization admin has to approve the request from the organization's OAuth application policy settings.